**Q: I remember `/plugin install x --marketplace owner/repo` asking me to confirm the marketplace and pick a scope. Today Claude Code just installed the plugin. Is something broken?**

Nothing is broken; the behavior depends on your version and the source type. From Claude Code v2.1.339 onward, typing that command in a session with a git address such as `owner/repo` installs the plugin at user scope with no confirmation. User scope means the plugin is enabled for you in every project on that machine.

```text
/plugin install deploy-helper --marketplace your-org/plugins
```

The flow you remember applies on earlier versions. It also still applies when the source is a local path or a hosted `marketplace.json` URL. In those cases you confirm the marketplace if it hasn't been added yet, then pick user, project, or local scope in the plugin's details.